A museum's IT administrator, Ingrid, has an Agent SDK agent whose only job is checking catalogue records for typos. It currently sees the whole server disk, can reach any website and holds its own API keys. That seems like far more than proofreading requires.

The principle that applies is least privilege: when needed, restrict a Claude Code or Agent SDK agent to only the capabilities its specific task requires. There are options for four kinds of resource. For the filesystem, mount only the needed directories and prefer read-only mounts. For the network, restrict traffic to specific endpoints through a proxy. For credentials, inject them through a proxy instead of exposing them directly. For system capabilities, drop Linux capabilities in containers. Ingrid mounts the catalogue folder read-only, routes traffic through a proxy that holds the keys, and drops the container's Linux capabilities.